**Besides the eval and server stuff, I keep hearing about goals, swarms and personas in MCPJam. Does the Claude connector have tools for those?**

It has several. The MCPJam connector for Claude, which connects Claude to MCPJam projects for testing MCP servers, includes three tools that name goals: `create_goal`, `archive_goal` and `cancel_goal_run`. Swarms appear in `create_swarm`, `archive_swarm` and `cancel_swarm_run_insights`. For personas there is `create_persona`. Insights show up in two cancellation tools, the swarm one already mentioned and `cancel_study_insights`. Notice the verbs in the names: the goal and swarm tools here use "archive", whereas evaluation suites have a delete tool, `delete_eval_suite`.